# The RBAC Role object in the Claude API

Claude Enterprise organizations can retrieve their RBAC Roles through the Claude API with `GET /v1/organizations/rbac_roles`, an endpoint called List RBAC Roles that belongs to the beta organization API. The RBAC Roles API is limited to Claude Enterprise organizations. Each entry that the endpoint returns is a BetaRBACRole object with six fields.

| Field | Type | Content |
|---|---|---|
| `type` | string | The object type, always `"rbac_role"` |
| `id` | string | The role's identifier |
| `created_at` | string | When the role was created |
| `display_name` | string | The role's name |
| `source` | object | Whether the role is built-in or custom |
| `updated_at` | string | When the role was last updated |

Both time fields hold RFC 3339 datetime strings. A value such as `"2024-10-30T23:58:27.427722Z"` is typical of the format.

Two fields identify a role, but they are not equally durable. The `display_name` is the name of the role, and for a built-in role it is the name Anthropic gives to the access that the role grants. Anthropic may rename it. A program that must point at the same role over time should therefore save the `id`, which looks like `rbac_role_016J8xVtKpDq3Wy9ZmN2hR4s`.

The `source` field is a nested object, not a plain string. Its own `type` is either `built_in` or `custom`, for example `{"type": "built_in"}`. This list of values is open, because further values may be added. A role whose `source.type` differs from `built_in` is therefore not necessarily `custom`, and code should test for each value by name.